**Starting from a sample list and tailoring it to a site**

Every application has its own idea of what Claude should flag, so the category names used in moderation are adjustable. A site aiming to keep minors from creating content could add "Underage Posting." For a social media platform, Anthropic's example covers Violent Crimes, Non-Violent Crimes, Sex Crimes, Child Exploitation, Sexual Content, Self-Harm, Hate, Indiscriminate Weapons, Conspiracy Theories, Privacy, Intellectual Property and Specialized Advice. These labels are called unsafe categories.